**Looking up models through the beta namespace in Go**

Model information can be fetched for one model or for many. A single model is at GET /v1/models/{model_id}, and the list is at GET /v1/models. In the beta namespace of Anthropic's Go SDK, both describe models with `anthropic.BetaModelInfo`: one pointer for the single lookup, and a `pagination.Page` of values for the list. The matching methods are `client.Beta.Models.Get` and `client.Beta.Models.List`.

```go
client.Beta.Models.Get(ctx context.Context, modelID string, query anthropic.BetaModelGetParams) (*anthropic.BetaModelInfo, error)
client.Beta.Models.List(ctx context.Context, params anthropic.BetaModelListParams) (*pagination.Page[anthropic.BetaModelInfo], error)
```